A developer has staged some changes in git and asks Claude to review them. For an installed Agent Skill to be found at that moment, Claude needs wording that says what the Skill does and that names this situation in specific key terms. The following line does so by mentioning git diffs, commit messages and staged changes:

```yaml
description: Generate descriptive commit messages by analyzing git diffs. Use when the user asks for help writing commit messages or reviewing staged changes.
```

That line is the Skill's `description` field, the part of `SKILL.md` that makes discovery possible.